Dispatchers at a bike-share operator chat in claude.ai with a private dock-status server, a Model Context Protocol (MCP) server on the company network. It works well enough that a backend developer wants an overnight rebalancing job, written in code, to call the same tools. Her plan lists the existing connection as "already done."

That line needs changing. The existing connection is an MCP tunnel in Claude Enterprise, which exposes a private MCP server to organization members as a custom connector in claude.ai. It covers use from claude.ai only.

Whether the overnight job calls the Messages API or runs on Claude Managed Agents, it needs a separate MCP tunnel on Claude Platform. The operator ends up with two tunnels to the same dock-status server: the Claude Enterprise one for dispatchers in claude.ai, and the Claude Platform one for the job.